**Q: IT changed our inference provider and my remote Claude job on the SSH host got stopped. How do I resume? And can IT count on every old job having stopped?**

Open the session in Claude Desktop, and the work can continue with the new settings. Claude Desktop can end a Claude Code engine on the SSH host that started before certain managed configuration changes, a new inference provider among them, and doing so cuts short a running turn and its commands.

IT shouldn't assume that every old engine has stopped. Claude Desktop does this when it launches and reaches the host. An administrator who needs to be sure that an engine has stopped should end that engine manually.